**The `replay-user-messages` option (Claude Agent SDK)**

`replay-user-messages` is the option that the Claude Agent SDK needs in order to deliver checkpoint UUIDs in the response stream. File checkpointing uses a user message's UUID as the restore point for a rewind. When the option isn't set, `message.uuid` is `undefined` or missing on user messages. Pass it in the extra arguments with an empty value.

Python:

```python
options = ClaudeAgentOptions(
    enable_file_checkpointing=True,
    extra_args={"replay-user-messages": None},
)
```

TypeScript:

```typescript
const opts = {
  enableFileCheckpointing: true,
  extraArgs: { "replay-user-messages": null }
};
```